**The `anthropic-public-registry` references for an MCP tunnel release**

Three references under `us-docker.pkg.dev/anthropic-public-registry` make up a Claude Enterprise MCP tunnel release: the Helm chart, the proxy image, and the tunnel client image.

```text
us-docker.pkg.dev/anthropic-public-registry/charts/tunnel@<chart-digest>
us-docker.pkg.dev/anthropic-public-registry/images/tunnel-gateway@<gateway-digest>
us-docker.pkg.dev/anthropic-public-registry/images/tunnel-client@<client-digest>
```

Each reference goes through two cosign commands (cosign 3 or later). `cosign verify` checks its signature, and `cosign verify-attestation --type slsaprovenance1` checks its provenance. Fill the digest placeholders with values from the MCP tunnel releases page.